Halfway through a sales call, a ski-resort chain tells its chatbot contractor only that "we're on Foundry." The trip-planning bot holds week-long conversations with guests, and the contractor wants to swap old messages for a Claude-written summary whenever a booking is confirmed.

On-demand compaction does this. It is a Messages API beta in which a request carrying `"compaction": {"type": "summarize"}` and the `compact-2026-09-04` beta header returns a summary block instead of a reply.

Before picking a model, the contractor has to ask who hosts the deployment, since "Foundry" covers two offerings. Microsoft Foundry (hosted on Anthropic) lists 17 models for the feature. Microsoft Foundry (hosted on Azure) has the shorter list of seven: Claude Opus 5.5, Claude Opus 5, Claude Opus 4.8, Claude Sonnet 5.6, Claude Sonnet 5.5, Claude Sonnet 5 and Claude Haiku 5.5.